Before adding anything new to Claude, an office manager at an architecture practice likes to know whether anyone has checked who built it. A colleague has asked for a tool that suggests matching colors, and she is reading its listing.

The Claude marketplace answers her question in a field called "Developer tier". For Color Palette Generator, made by Pagespool, that field reads "Verified". The marketplace defines the label this way: "Verified plugins come from developers whose identity Anthropic has verified." The check described there concerns the identity of the developer, so the label tells her that Anthropic has verified who is behind the plugin. A "Learn more" link sits beside the definition, and the "Made by" line on the same listing names Pagespool.